Administrators can restrict where Claude Desktop users on Amazon Bedrock browse and pick saved Claude Code sessions on SSH hosts, both by host and by folder. Listing and selecting through `/resume` are unavailable on any host not permitted by `sshHostAllowlist`. At the folder level, the test uses the folder's real location on the host, which must fall inside `allowedWorkspaceFolders` when that key is set. Setting the key to an empty list leaves no folder eligible.